A drop in the context window from 1M tokens to 200K tokens can result from a model fallback in Claude Code. Starting with release 2.1.286, the tool tells the user when a fallback has caused that drop. It does so in two places: the autocompact-thrashing error and the model fallback notice.